**Q: Supermetrics plugin in Claude: can I share dashboards with other people?**

Yes. The Claude marketplace listing for Supermetrics Marketing Analytics, a plugin for analyzing and managing ad campaigns and social media, includes the line "Share Claude-generated live dashboards." By that description, Claude generates the dashboards, they are live, and users can share them. Two of the plugin's listed tools have dashboards in their names: `manage_dashboards` and `get_dashboards`. Dashboard sharing appears in the listing next to querying data, analyzing performance and managing ad campaigns across 200+ platforms.